**Q: I'm designing my first system with several AI agents. What should I think hardest about before I write any code?**

Think hardest about how you divide the work between the agents. Anthropic's article "Building multi-agent systems: When and how to use them" (January 23, 2026) calls this the most important design decision when adopting a multi-agent architecture. It recommends context-centric decomposition, which means dividing work between agents by the context each piece needs, not by the type of work. Anthropic says it has observed teams frequently making this choice incorrectly. The result is coordination overhead that negates the benefits of using multiple agents in the first place.